**Q: Our company has a spending commitment with Anthropic. My understanding is that any customer can put the whole commitment toward partner tools in Claude Marketplace. Is that how it works?**

Not quite, because two limits apply. According to Anthropic's Claude changelog entry of November 4, 2026, the option is for eligible enterprise customers, and it covers a portion of their committed Anthropic spend. The exact wording is: "Eligible enterprise customers can apply a portion of their committed Anthropic spend toward these solutions." The solutions in question are the partner agents and products in Claude Marketplace, where teams find partner tools and services to get more from Claude. There were over 25 of them as of that date, including new listings such as Cyera, Netlify, AirOps, and Glean.